**Support reply: "Can my `ant` worker wake on a webhook?"**

Hello Tomasz,

You wrote that your `ant` CLI worker for self-hosted Claude Managed Agents (beta) sits idle most of the day, and you asked whether a webhook could start it instead. It can't. The CLI worker polls in always-on mode, can launch a sandbox per session, and handles memory stores with the default sync settings. Webhook triggering and custom tools are outside what it supports.

The SDK workers, available in Python, TypeScript and Go, do support the pattern you want. In it, a handler wakes when the `session.status_run_started` event arrives and then begins polling for work. You subscribe to that event by defining a webhook endpoint in the Claude Console.

Please weigh one cost before switching. Your current long-running poller sends only outbound HTTPS requests, so nothing on your side is exposed to Anthropic. Dropping the idle poller means hosting a webhook endpoint that Anthropic is able to reach.

Your ticket also mentioned a custom tool planned for next quarter. That alone calls for an SDK worker, whichever way work gets claimed. The SDK workers offer everything on this list:

- always-on polling
- webhook triggering
- a sandbox per session
- custom tools
- memory stores with sync that you can configure

So you could move to an SDK worker now, keep polling continuously, and add the webhook handler once you are ready to run a reachable endpoint.